**The CRC validation test for a Zoom webhook server**

CRC (Challenge-Response Check) is the validation request Zoom sends to a webhook URL, and the partner-built Zoom plugin's webhook server example tests it with curl. The command POSTs JSON to `/webhook` with the event `endpoint.url_validation`, a `payload.plainToken` and an `event_ts`:

```bash
WEBHOOK_BASE_URL="http://YOUR_DEV_HOST:3000"

curl -X POST "$WEBHOOK_BASE_URL/webhook" \
  -H "Content-Type: application/json" \
  -d '{
    "event": "endpoint.url_validation",
    "payload": {
      "plainToken": "test_token_123"
    },
    "event_ts": 1654503849680
  }'
```

The server is expected to return JSON containing the same `plainToken` along with an `encryptedToken`.